Nadia and Phil share an office at a veterans services agency. Phil's Claude Desktop searches the web and saves files into his folders, while Nadia cannot find those options and assumes she clicked something wrong during setup.

Differences like this can be normal in Claude Desktop connected to Claude for Government. The organization's settings and the user's computer decide which features a person has, such as web search, working in folders, and Code, which is for software development. A colleague may therefore see something different in the same app. When a feature is missing for Nadia, she asks her organization's owner, naming the feature she expected, for example working in folders.